Ten skills for planning social media content and social media scheduling come bundled in one entry of the Claude marketplace's plugin catalog. That entry, found at claude.com/marketplace/plugins/social-media-scheduling-automations-app, is named Social Media & Scheduling - Automations.app. The count of 10 skills and the focus on content planning and scheduling both come from the plugin's own listing.